**Comparison: the recap and the optional controls in Claude's July 9, 2026 update**

A single Claude changelog entry, dated July 9, 2026, marked Beta, and filed for individual accounts on the Claude product, announced two different kinds of things. One is a report that Claude gives to the user. The other is a pair of controls that the user sets.

| | Reflect | Break reminders and quiet hours |
|---|---|---|
| Kind | A recap of the user's time with Claude | Controls the user can set |
| User's role | Reads the recap | Chooses whether to set them |
| Key detail | Given once a month | Optional |

Reflect is the report. It sits in the Wellbeing part of Settings, at Settings > Wellbeing > Reflect, and it arrives on a monthly rhythm. Its contents answer three questions. Which topics took the user's time? On which day, and at which hour, was the user most active? What can be observed about the way this person works with Claude? For the last question, the recap offers a few observations.

Break reminders and quiet hours are the controls. The changelog describes them in one sentence: "You can also set optional break reminders and quiet hours." Someone who wants to learn their busiest day with Claude would open Reflect, while someone who wants a reminder to take a break would set a break reminder.